Knitters paste a pattern into a Rust terminal tool and Claude explains the stitches. Right now any failure ends the program. The author wants two cases reported gently, too many requests and an answer that takes too long, while anything else still goes up to the caller.

One `match` on the result of `create` covers this in the Claude API Rust SDK, which is in beta. It needs two imports: `CallError`, whose variants describe how a call failed, and `ApiErrorKind`, which `kind()` returns for an API error.

```rust
use anthropic::{ApiErrorKind, CallError};

match client.messages().create(params).await {
    Ok(message) => println!("{}", message.text()),
    Err(CallError::Api(error)) if error.kind() == ApiErrorKind::RateLimit => {
        eprintln!("Rate limited: {error}");
    }
    Err(CallError::Timeout(error)) => eprintln!("Timed out: {error}"),
    Err(error) => return Err(error.into()),
}
```

An API error of any other kind fails the guard and reaches the last arm, which propagates it. No retry loop is needed, since the SDK retries failed requests itself.